**CLM integration in vendor-agreement-review**

The `vendor-agreement-review` skill in Anthropic's claude-for-legal repository includes steps for a connected CLM (contract lifecycle management) MCP. If one is connected, Claude is to do three things after the review. It checks whether the counterparty already has agreements with the company, which may inform negotiating posture. It pulls the workflow template that matches the agreement type. It also offers to create the CLM record with the review memo attached and approvers pre-routed.